The single agent loop kit's README names three good reasons to keep a subagent instead of folding it into the main agent: parallel research across fresh contexts, independent verification, and work that reads far more than the main agent needs afterwards. It describes such subagents as ones that earn their context, and it lists a system built on them among the cases that do not need the kit. The README adds that the audit, the kit's first step, which gives every subagent a verdict, will say so.